At quarter end, the lone analyst at a small buyout firm owes several deliverables at once: company summaries, an update for investors, a review document for the fund, a note on valuation changes and a breakdown of returns. He would like one starting point for all of it.

Within the Chronograph GP plugin for Claude, that role belongs to the `chronograph-gp-analyst` agent. Its listing calls it an "End-to-end GP portfolio and fund analysis orchestrator," GP meaning general partner. Among the outputs it builds are portfolio-company one-pagers, LP (limited partner) quarterly updates, fund quarterly review packs, markup/markdown briefs on valuation changes, and TVPI attribution, which traces total value to paid-in capital back to individual companies. The plugin's other agents each cover one kind of job, while this one spans the analyst's list. The plugin works against the firm's Chronograph data.